A librarian named Tobias is writing a tool that maps his library's Notion workspace, showing what sits inside what. For every object he fetches, he needs to know which kinds of container it can report, so that his code handles each case.

The notion-api skill in Anthropic's claude-tag-plugins repository includes a Notion API reference that answers this. Each object carries a `parent` whose `type` names the container, and the reference lists five types:

- `data_source_id` appears on a page that is a database row.
- `database_id` appears on a data source, the part of a database that owns a schema and rows.
- `page_id` appears on a sub-page or an inline database.
- `block_id` appears on a block nested under another block.
- `workspace` appears on a top-level object and is read-only.

Tobias can branch on `type` and read the key with the same name.